**How to Set Up the PostHog Plugin in Claude Code**

These steps link Claude Code to a PostHog analytics platform through the PostHog plugin from the Claude plugin marketplace on claude.com. After setup, PostHog's analytics, feature flags, experiments, error tracking and insights can be used from the coding tool itself.

**Step 1: Install the plugin.** Run this command:

```
claude plugin install posthog
```

**Step 2: Authenticate.** Sign-in uses OAuth and is started with the following command:

```
/mcp
```

**Step 3: Account for where PostHog runs.** Two deployments have their own setting. Users on PostHog's EU Cloud can add this suffix to the end of the MCP (Model Context Protocol) URL:

```
?region=eu
```

A self-hosted PostHog instance is supported through an environment variable named `POSTHOG_BASE_URL`.

**Step 4: Try a prompt.** Requests are written in plain language. The plugin's marketplace listing offers samples, and they fall into two groups. Some ask for existing data:

- "Query page views by country"
- "What are my top errors this week?"
- "Show me my feature flags"

Others ask for something new to be made in PostHog:

- "Create a feature flag for 50% of users"
- "Create an experiment to test the new checkout flow"